Before choosing an identity library for an HTTP-based Model Context Protocol (MCP) server, architect Amara wants to know which standards her team could meet. MCP authorization, in specification version 2026-07-28, builds on established ones and implements only a selected subset of their features, aiming for security and interoperability while staying simple:

- OAuth 2.1 (draft-ietf-oauth-v2-1-13)
- Bearer Token Usage (RFC 6750)
- Authorization Server Metadata (RFC 8414)
- Dynamic Client Registration (RFC 7591)
- Resource Indicators (RFC 8707)
- Protected Resource Metadata (RFC 9728)
- Authorization Server Issuer Identification (RFC 9207)
- OAuth Client ID Metadata Documents (draft-ietf-oauth-client-id-metadata-document-00)
- OpenID Connect Discovery 1.0
- OpenID Connect Dynamic Client Registration 1.0

Amara can compare candidate libraries against these ten. Two are drafts, and RFC 7591 registration is deprecated in this MCP version, kept for backwards compatibility.